Waiting is the recommended response to some failures that keep a Claude Code session from starting until its organization's settings load. The user allows the dialog to make its retry or reruns the command at a later time, and looks at status.anthropic.com when the failure persists. The message wordings that call for this are `Anthropic asked it to retry shortly`, `Anthropic returned an error` and `timed out`.